Hiro founded a small consultancy and can say in one sentence which companies and which buyers suit it best. He has no list of real people who fit that description, and no sense of which to approach first.

That one-sentence description is an ICP, or ideal customer profile, and the ICP-driven prospecting skill in the Apollo plugin for Claude takes it in plain English. The marketplace listing's example reads: "Find me 20 CFOs at Series B fintech companies in the US with over 200 employees."

Apollo then carries out four steps. It searches for matching companies. It bulk-enriches their firmographic data, meaning the descriptive facts about each company. It finds the decision-makers. Finally, it returns a ranked lead table with ICP fit scores. The ranking and scores address Hiro's second question by ordering the leads he asked for.